**Decision guide: graceful or forced stop for a self-hosted Managed Agents session**

When you stop a session in a self-hosted Claude Managed Agents environment (beta), you act on its work item, the queue entry that a worker is handling. The stop endpoint offers two modes.

| | Default stop | Forced stop |
| --- | --- | --- |
| How to request | No extra parameter | `force: true` (Python `force=True`, CLI `--force`) |
| State after the request | `stopping` | `stopped`, immediately |
| Waits for worker confirmation | Yes | No |
| When the worker learns of it | Next lease heartbeat | Next lease heartbeat |

**Choose the default** when you want `stopped` to mean that the worker has confirmed. The worker picks up the request at a heartbeat, cancels the tool calls in flight for the session, and reports the shutdown, and only then does the state change from `stopping` to `stopped`.

**Choose force** when you need the work item marked `stopped` now, without that confirmation.

**Don't choose force to halt a tool faster.** The last table row is identical for both modes: the worker finds out at its next heartbeat either way, so a running tool call ends no earlier.

One kind of tool resists cancellation. A worker built on the Python SDK has no way to cancel a synchronous custom tool, meaning one defined with `@beta_tool`. It gives such calls up to 150 seconds in total to finish. Any tool still unfinished after that is left running, and the worker posts an error result for the call.